Best-effort availability is what ordinary Claude API requests receive on the default standard tier. A different level of service aims for 99.5 percent uptime and gives requests prioritized computational resources, and its name is Priority Tier. Only an organization that already holds a capacity commitment can use it, because service tiers are legacy and Anthropic has ended sales of those commitments. A team without one that needs guaranteed capacity for its Claude API workload should contact Anthropic sales.